**What stays the same when a telemetry update moves to a cloud route**

Moving a telemetry destination update from `api.anthropic.com` to Claude Platform on AWS or to Google Cloud (Anthropic managed) changes the base URL and the authentication, but two header lines carry over untouched. All three curl examples for `POST /v1/organizations/telemetry_destinations/{destination_id}` declare a JSON body and use the version value `2026-10-21`. The shared headers are `Content-Type` and `anthropic-version`:

```bash
-H 'Content-Type: application/json' \
-H 'anthropic-version: 2026-10-21'
```